`secret`, written `Secret` in C# and Go, is required for memory store access from a self-hosted Claude Managed Agents sandbox (beta). It is a per-session credential carried on the work item that your worker claims. The environment service key cannot stand in for it here: although `ANTHROPIC_ENVIRONMENT_KEY` authorizes polling the work queue and submitting results, the memory store endpoints reject it. Pass the `secret` only to the sandbox for that session and never log it.